Lab technicians use a chemistry assistant that can launch molecular simulations. Once a simulation starts, they expect to keep asking about reagents, yet the developer's design makes everything wait for the slow call, and a canned "please hold" message covers the gap.

Async tools in Claude Managed Agents (beta) remove that wait. Pass `async_tools` when the session is created, which is the `POST /v1/sessions` call made on every run. The agent can then keep working and answer messages while slow tool calls are still running.

The client code has a duty in return: it answers each tool call as that call's event arrives. For the chemistry assistant, this means watching the session's event stream and dealing with each simulation call when its own event shows up.